**`ClientOptions` export**

`ClientOptions` is the interface for client options in the Anthropic TypeScript SDK (anthropic-sdk-typescript). Version 0.5.7, released on 2023-07-19, exported it, which made the interface available for application code to reference by name. A similarly named type, `RequestOptions`, was exported separately in version 0.6.1, released on 2023-08-23, about a month later.